**Short names for claude.ai skills in Claude Code lists**

Provided no other command had taken its short name, a skill synced from claude.ai was listed under that short name starting with Claude Code 2.1.281, released September 23, 2026. The change reached `/skills`, `/context`, the Installed list in `/plugin` and the `/` menu. It did not extend to skills whose short name collided with another command. The longer form that the short name replaced was `anthropic-skills:<name>`.